**Zoomed-in screenshots with the single computer use tool**

A zoomed-in screenshot of the screen is an action that can be switched on or off for version `computer_20251124` of the computer use tool in Claude's beta Messages API (`POST /v1/messages`). The switch takes `true` or `false`, and a tool definition may omit it because it is optional. The field that holds this choice is `enable_zoom`.

```json
{
  "type": "computer_20251124",
  "name": "computer",
  "display_width_px": 1280,
  "display_height_px": 800,
  "enable_zoom": false
}
```